Which model powers a Claude Managed Agents agent, and how is it configured? In Terraform, the answer is a group of four read-only attributes: `id` for the model itself, plus `effort`, `inference_geo` and `speed` for its settings. The public beta Anthropic provider (`anthropics/anthropic`) returns the group for every agent in the `anthropic_beta_agents` data source, under `items.model`.

```hcl
data "anthropic_beta_agents" "agents" {}

output "first_model" {
  value = data.anthropic_beta_agents.agents.items[0].model
}
```